**What should I do before picking an architecture?**

*New to all this! I want Claude to answer our support tickets and haven't built a thing yet. I keep going back and forth between one API call, a chain of calls, and an agent. What's step one?*

Write down what a good result looks like. That comes before the choice among a single request, a workflow, and an agent, because it gives you something to test the simplest option against.

For support tickets, your definition of a good reply might have three parts: it answers the customer's question, it follows your refund policy, and it needs only light edits before sending. With that on paper, you can try a single request to Claude, compare its replies with the definition, and see whether it falls short.